**Telling apart the ways a Managed Agents workflow run fails**

A failed workflow run in the beta Claude Managed Agents API is classified by its error's `type`, which comes with a `message`. If the agent-written plan broke or the server rejected it, the type is `program_error`. Creating more threads than a run is allowed gives `thread_limit_error`, and a failure that fits no dedicated type gives `unknown_error`. Running out of time produces a brief server-written message, free of anything from the run or its agents, under the type `timeout_error`.